**My skill never kicks in. What should I change?**

*I built an Agent Skill for Claude Code last week and I'm happy with the instructions, but when I ask for exactly the thing it's meant for, Claude carries on as if it doesn't exist. Any ideas?*

Start with the `description` field in the SKILL.md frontmatter, the YAML block at the top of the file. Claude reads that text to judge whether a skill is relevant, so its wording matters. Look at how you really phrase your requests and add those keywords.

Suppose the description mentions "onboarding" but you tend to type "explain this repo" or "where does this code live." Work those phrases into the description, staying within its 1,024-character limit.